Correlating responses needs only that no two of a sender's unanswered requests share an `id`, and that suffices under every transport. JSON-RPC 2.0 merely has the receiver echo the value and demands no uniqueness, so MCP supplies the rule itself. A counter that always increases, kept per client object as in the TypeScript and Python SDKs, satisfies it. SEP-2567, created 2026-03-11, made this MUST NOT the Model Context Protocol's replacement for the earlier ban on reusing an `id` within the same session.